The download link for the Claude Desktop macOS `.pkg` is:

```
https://claude.ai/api/desktop/darwin/universal/pkg/latest/redirect
```

It serves the newest version whose rollout has completed. Administrators of third-party (3P) deployments use it to get the package that they deploy over an earlier install on a Mac. That package needs to be version 7.37095.0 or later and no older than the app that the Mac already has.